The Airfield Directory plugin, found in the Claude marketplace, includes an airfield search with worldwide coverage. According to its listing, the search spans 40,000+ airfields, and a pilot can look one up in three ways: by its ICAO code (the airfield's international identifier), by its name or by its city. The listing also says the plugin performs geo searches.